**Q: I run my own practice and juggle lots of matters, so I figured the litigation-legal plugin would set me up like in-house counsel. Is that how it works?**

It does not. For the role `solo`, the `/cold-start-interview` skill in anthropics/claude-for-legal tells Claude not to run the In-house path. Its reasoning is that reserves, ASC 450, board memos and settlement-authority ladders up to a GC (general counsel) are the wrong frame for a solo practice.

You get two paths in sequence instead. First comes the dedicated Solo path (Sections S1–S3), covering caseload, client expectations, contingency or retainer economics, and office management. The Firm-associate path (Parts A–D) follows, because solo practitioners still write briefs and work cases.